**Security audit checklist for `auth.issuers` in self-hosted Claude Managed Agents**

Work through these items for each issuer entry, the block in the server's settings file that trusts tokens from one OpenID Connect (OIDC) provider.

**Is the issuer URL shared with other organizations?** Google and GitHub Actions sign tokens for every customer under one issuer URL, so strangers can get a token for your audience. Group mappings like these, from the standard sample entry (`name: okta`, `issuer_url: https://login.example.com/oauth2/default`, `audiences: [api://cma-server]`), are unsafe with them:

```yaml
roles:
  - group: cma-admins
    role: admin
  - group: "eng-*"
    role: developer
```

**If it is shared, `roles` is the only barrier to outsiders. Verify that:**

- `groups_claim` names a claim whose values belong only to your callers: `repository_owner_id` is one for GitHub Actions, and Google calls for `sub` because its tokens have no groups.
- Nothing matches on `email`. A personal account can carry a company address.
- Every value appears in quotes as a `group`, free of `*` and `?`.
- All other `roles` entries are gone.
- `default_role` is unset.

**Does your own authorization service replace the built-in roles?** In that case the server never reads `roles`, and refusing outsiders is that service's job.

**Who holds `admin`?** Map it to exact group names. An administrator can start a session that uses any user's vault, so every admin group must be trusted with every user's MCP tokens.

**Who holds `developer`?** This matters when the server forwards session metadata to other services in request headers or agent tokens. A `developer` may put any value in the forwarded keys, while a `user` who sets one receives a `403`. The receiving services might rely on those values, so reserve `developer` for people trusted to choose them and assign `user` to the rest.